**`oidc` (Claude apps gateway)**

The `oidc` block in the Claude apps gateway's `gateway.yaml` connects the gateway to an identity provider (IdP) over OpenID Connect (OIDC). It covers the IdP's issuer, the client, and the claim mapping, and it decides who can sign in. `oidc` is required: it is one of five sections, with `listen`, `session`, `store` and `upstreams`, that every gateway configuration file must have.